**IP allowlists and the MCP tunnel's egress address**

An IP allowlist, where a Claude Enterprise organization has one, must include the egress address used by the MCP tunnel deployment or by its forward proxy, and an Owner is the person who adds it. The firewall has a separate job: it must allow DNS, plus outbound connections on TCP 443 to the required hostnames. When the network has a forward proxy, that proxy is set up first, ahead of the install.